**Decision guide: questions to ask when evaluating Claude Managed Agents**

Claude Managed Agents is Anthropic's set of APIs for building and deploying agents. The answers below reflect what Anthropic stated on September 28, 2026.

**Are your agents gaining access?** Anthropic observes that companies are shifting from question-answering AI to agents that work across business units, draw on proprietary data and act for users. As models improve, agents find more uses and receive more access. Anthropic's position, which is also its rationale for collaborating with NVIDIA on agent security, is that the need to control and check an agent grows with its access.

**Do you need a record of agent activity?** Managed Agents provides audit trails, which record what each agent did. Execution tracing is built into its governance features.

**Must agents fit the permissions you already run?** The product integrates with a company's existing access controls. When agents are given access to real systems, scoped permissions and identity management are built in.

**Do you want to decide where the work runs?** The sandbox is the isolated environment in which an agent's work happens, and companies can bring their own sandbox setup. There are two options for a sandbox you control: your own infrastructure or a managed provider.

**Are you adding agents to your own product?** Asana is a precedent. It built AI Teammates, agents that take on tasks and draft deliverables alongside people in Asana projects. Anthropic says the team added advanced features faster with Managed Agents than it could have otherwise.

**Can you start now?** Anthropic said Managed Agents was available as of September 28, 2026.